An application that rewrites its `system` prompt, alters its `tools`, or edits earlier messages was the kind to inspect ahead of a switch from Claude Fable 5.1 to `claude-fable-5-2` or `claude-mythos-5-2`. The November 9, 2026 release notes gave that advice because Claude Fable 5.2 and Claude Mythos 5.2 answered a failed prefix check with a 400 error on all accounts whenever one setting was unset. The setting was `prefix_mismatch_behavior`.